Mei, a data engineer, asks Claude in her team's Slack channel to pull information from an outside service, and it can't. Before messaging an admin, she wants to know what Claude can actually reach from this channel.

The channel's Claude Tag Configure page answers that. She clicks **Configure** in the footer of a Claude reply in the channel and opens the **Tools and access** tab. It shows the channel's resolved connections along with any allowed domains. As a member, Mei can read those lists, but she can't change them there.

Plugins work differently. The **Plugins** card on the same tab lists the plugins the channel has, and members are able to add plugins from that card, unless an admin has restricted editing to admins.